A florist who pays for Claude Pro spends her lunch break hunting for a number to ring, because she would rather explain her billing question out loud than type it. There is no number to find. Anthropic provides support for Claude and Console accounts in writing only, through two channels: the support messenger (a chat panel opened from inside the product or the Help Center) and email. Phone, video and live chat support are not offered. She should open the messenger, describe the problem, and read the reply there or in her inbox.

One exception applies to larger customers. An Enterprise customer who needs a live working session can arrange one through their Anthropic account team. That route belongs to Enterprise customers, so the florist's path remains the written one.